**Tidying up `mcp-tunnel/data` on our manually installed tunnel. Which files must survive for the next certificate renewal?**

Keep `data/tls.key`, `data/ca.crt`, `data/ca.key` and `data/tls.ext`. Renewing the server certificate of an MCP tunnel on Claude Platform (research preview) without programmatic access reuses all four and replaces `data/tls.crt`. The CA registered in the Claude Console stays as it is.

From `mcp-tunnel/`, export `TUNNEL_DOMAIN` if the shell is fresh, then create a signing request and sign it:

```bash
export TUNNEL_DOMAIN=YOUR_TUNNEL_DOMAIN_HERE
openssl req -new -key data/tls.key -out /tmp/server.csr \
  -subj "/CN=${TUNNEL_DOMAIN}"
openssl x509 -req -in /tmp/server.csr \
  -CA data/ca.crt -CAkey data/ca.key -CAcreateserial \
  -out data/tls.crt -days 90 \
  -extfile data/tls.ext
```

The `-days 90` option gives the new certificate 90 days of validity.